**What an environment worker does after a claim**

The environment worker, the process you run for a Claude Managed Agents self-hosted sandbox (beta), starts a claimed work item by downloading two things: the agent's skills and the session's memory stores. Claude, which runs on Anthropic's side, then requests tool calls. The worker executes each one locally and posts its result back. Tool inputs and outputs therefore still flow to Managed Agents at Anthropic. The downloads are copies held by the sandbox for the session, and Anthropic continues to store the skills and memory stores.